A director of systematic strategies has more ideas to test than her small team can code. She asks how a group of AI agents could share the work without taking the final call away from her researchers.

Anthropic's guide "The AI Investment Firm" lays out a research loop run with agents, with three roles. A planner agent proposes hypotheses. Researcher agents write and test signal code, working in isolated copies of the codebase. An evaluator agent scores each signal against the firm's criteria. The decision stays with people: the human researchers review the scored signals and decide which to pursue. The guide lists this loop as one of four main use cases for Claude in front-office quantitative research, and it notes that researchers increasingly run fleets of agents that generate, implement and score signals.